**A coding assistant that narrates its steps but not its reasoning**

Users of a coding assistant built on Claude Sonnet 5.6 may want to see what Claude is about to do before each tool call, while the app keeps reasoning off the screen. Both kinds of content arrive in `thinking` blocks in the Claude API, and `display: "summarized"` leaves no marker to sort them. The setting that solves this is thinking `display: "updates"`, sent with the `thinking-display-updates-2026-08-18` beta. Every `thinking` block with text is then one of these between-tool notes, which the platform calls progress updates.